`clear_at` is used in turn-scoped system messages on Claude Platform, and it requires the beta `mid-conversation-system-clear-at-2026-08-21`. All five platforms have the feature in beta: the Claude API, Claude Platform on AWS, Amazon Bedrock, Google Cloud Vertex AI and Microsoft Foundry. On Bedrock and Vertex AI, pass that value as a beta. The supported models are those that accept mid-conversation system messages, which excludes Claude Sonnet 5.